Couples chat with a wedding-planning assistant for a long time before catering comes up. To keep things lean, the developer waits for that moment and then puts a caterer lookup function at the front of the tool list in the next Claude API request. From that turn, the prompt cache that the conversation had built up stops matching.

When adding a tool mid-conversation breaks the cache, the likely cause is that the tool was prepended to the tools array. Claude API tool use has a way around this. Declare the tool with `defer_loading: true` from the first request, and let tool search load it inline, instead of adding it to the array later. At least one tool must stay without `defer_loading: true`, and the tool search tool itself is never deferred.